**Picking the organization that issues ZDR enrollment links: a comparison**

A vendor runs four Anthropic organizations. Anthropic has told it that its customers ("end customers") apply directly for zero data retention (ZDR) on Covered Models, so one organization has to create the user profiles and the enrollment links. Three properties decide which can.

| Organization | On the Claude API | Set to **Customer use** | HIPAA readiness | Can it issue links? |
|---|---|---|---|---|
| A | Yes | Yes | No | Yes |
| B | Yes | Yes | Yes | No |
| C | Yes | No | No | No |
| D | No | Yes | No | No |

Organization A is the only fit. In most cases the fitting organization is the one that serves end customers. A vendor with no fitting organization asks its account team.

The **Customer use** setting, made in the Verification Portal, returns as a diagnostic later. When link creation answers with a `404` and the user profile ID is right, that setting and acceptance of the Platform Zero Data Retention terms are the two things to verify. Access can take a few minutes, and an error that continues is a matter for the account team.

Choosing the organization settles one prerequisite out of four. The vendor also needs a Legacy ZDR arrangement on the organization that serves end customers, an admin who can accept the terms in the Verification Portal, and Anthropic's approval of its company for Enterprise Frontier Safeguards. A company without that approval has to apply for it. It doesn't have to set Enterprise Frontier Safeguards up, and it may accept the Platform Zero Data Retention terms before the approval arrives.